**`SystemMessageParamContent` in the Claude API C# SDK v13**

`SystemMessageParamContent` is the content class for a system message in v13 of the `Anthropic` C# package (API version `2026-10-21`). It holds either a string or a list of `TextBlockParam`. Its beta counterpart, `BetaSystemMessageParamContent`, holds either a string or a list of `SystemMessageContentBlock`. These classes are specific to the system role, and the general block lists `List<ContentBlockParam>` and `List<BetaContentBlockParam>` no longer convert to them.